**Looking up migrated IDs in Zoom Team Chat**

When an integration needs migrated Zoom user IDs, it sends GET `/chat/migration/mappings/users`, the Zoom Team Chat API operation named `getMigrationUsersMapping`. Migrated Zoom channel IDs come from the parallel call GET `/chat/migration/mappings/channels`, named `getMigrationChannelsMapping`. The Zoom plugin for Claude, published in the anthropics/knowledge-work-plugins repository, lists this pair among the seven Chat Migration operations in its `team-chat.md` reference.